**Decision guide: does a task fall within the Airwallex plugin's listed skills?**

Airwallex makes a plugin for Claude that appears in the Claude plugin marketplace under the name Airwallex. It is described there as an Airwallex CLI plugin, where CLI stands for command-line interface, and it provides skills in six named areas. Comparing a task against those areas shows whether the plugin is a candidate.

**The task involves charging a customer.** Billing and invoicing are both among the plugin's skill areas, and they are named as two separate items.

**The task involves moving money.** Payments is the first area that the marketplace description names.

**A recipient has to be set up.** In finance, the party who receives a payment is called a beneficiary, and beneficiary creation is one of the listed areas.

**Cards are needed.** Card provisioning is covered by the plugin's skills.

**The question concerns money flowing in and out of a business.** Cashflow management is the last area in the description.

A task that matches none of these six areas (payments, billing, invoicing, beneficiary creation, card provisioning and cashflow management) falls outside what the Airwallex plugin's description names. The marketplace entry is at https://claude.com/marketplace/plugins/airwallex, where Airwallex is credited as the maker.